After finding the payment processor healthy, a site reliability engineer now believes his own company is causing checkout payments to fail. The fictional card-declines triage reference in Anthropic's `anthropics/oncall-kit` repository, a sample guide for a made-up web shop, has two correlation rows for internal causes. If the shop's own risk rejections spiked and a risk rule changed in the window, it usually means the rule is over-matching; the responder proposes a rule rollback and routes to `@risk-eng` (seen 4× in the sample data). If gateway 5xx errors are mixed with declines and a checkout deploy falls in the window, it usually means "our regression presenting as declines," and the incident should be treated as the deploy-rollout class instead (seen 2×). He would tell the cases apart by the decline reasons and by which change landed in the window.